A security reviewer at an online tutoring company is asked how an outsider could reach a tutor's data through the Zoom sign-in step. He needs the attack spelled out for his report.

The OAuth state-parameter page in the Zoom plugin, a partner-built Claude plugin in anthropics/knowledge-work-plugins, describes it as Cross-Site Request Forgery (CSRF) against an OAuth flow that has no `state` parameter. The attacker initiates an OAuth flow and gets an authorization code in the callback. Next, the attacker tricks the victim into visiting the callback URL with the attacker's code. The victim's app exchanges that code and links the attacker's Zoom account to the victim's app account. At that point the attacker has access to the victim's app data.

The page's remedy is `state`, a random value stored in the user's session and checked when the callback arrives.